Trivia night software needs each question delivered as data with a prompt and an answer. Its author wants to try the same request on Claude Fable and Claude Mythos models, and would rather not maintain a separate JSON-cleanup path for each version.

Structured outputs, a stable Claude Platform feature, make Claude's response follow a JSON schema sent with the request. Fable and Mythos support them in versions 5, 5-1 and 5-2, and `claude-mythos-preview` does too. That gives seven model IDs, which one loop in the Python SDK can cover with a single Pydantic class:

```python
from pydantic import BaseModel

client = Anthropic()

class Trivia(BaseModel):
    question: str
    answer: str

for model in [
    "claude-fable-5", "claude-fable-5-1", "claude-fable-5-2",
    "claude-mythos-5", "claude-mythos-5-1", "claude-mythos-5-2",
    "claude-mythos-preview",
]:
    response = client.messages.parse(
        model=model,
        max_tokens=1024,
        output_format=Trivia,
        messages=[{"role": "user", "content": "Write one geography trivia question."}],
    )
    print(response.parsed_output)
```